Failed long replies and failed turns on self-hosted Claude Managed Agents can come from how your model gateway handles model calls, so prepare the gateway ahead of the server restart. Long replies are at risk unless the gateway passes streamed output along the moment it arrives. Some turns can fail if it adds too many `cache_control` breakpoints: the allowance is none with the default provider and one with the `gateway` provider. So that models retain earlier thinking, Claude API requests should pass through with `thinking.block_binding` and the whole `anthropic-beta` header intact.